`eas-hosting`, one of the skills in the Expo plugin for Claude, deploys Expo websites and Expo Router API routes to EAS Hosting, which is labeled a paid EAS service. The skill covers exporting the web bundle and managing environment secrets. It also covers the command used for production and PR preview URLs:

```
eas deploy
```